Seven days of an active Team plan must pass before the team's included Claude API credits can be claimed, and the person who claims them is a Team owner. This wait applies to subscribers who upgrade from Claude Max or Ultra to Team. Their earlier link, which sent Max or Ultra credits to a Claude Console organization, ends with the upgrade.